A cost figure for a benchmark run in August 2026 reflects the list prices in effect when that benchmark ran, in USD, unless a note states another basis. The runs themselves were performed inside Anthropic, except where an individual benchmark reference names a different arrangement. These two defaults, internal runs and list prices at run time, govern the cost and quality measurements for Claude models in the Claude Platform guide titled "Optimizing for cost and intelligence."